**Error tied to the `speed` field**

*Only our low-latency endpoints broke when we tried Claude Opus 5.6. They differ from the rest by one option. Why would that matter?*

If that option is the one below, those endpoints are asking for fast mode:

```text
speed: "fast"
```

On Claude Opus 5.6, a request with this setting returns an error when fast mode isn't available for it. Requests that don't ask for fast mode aren't affected by this change, which matches the split you're seeing.

Before you move production traffic from Claude Opus 5.5, check the availability of fast mode for your Claude Opus 5.6 requests, then find every request that sets `speed: "fast"` and update it.